To get a copy of the remote server that Claude Desktop runs on a Linux host in SSH remote sessions, so that it can be preinstalled there, work in an empty folder on a Linux machine with `curl` and `zstd`. Three commands save the manifest as `helper-manifest.json`, download the archive for one version and build, and decompress it as `server`. This example uses the `linux-arm64` build, for a host where `uname -m` prints `aarch64`. The files come from the `claude-ssh-releases` path, and the archive is named `claude-ssh.zst`.

```bash
HELPER="<SSH helper version>"
HELPER_BUILD=linux-arm64
curl -fsSL -o helper-manifest.json "https://downloads.claude.ai/claude-ssh-releases/$HELPER/manifest.json"
curl -fsSL -o claude-ssh.zst "https://downloads.claude.ai/claude-ssh-releases/$HELPER/$HELPER_BUILD/claude-ssh.zst"
zstd -d claude-ssh.zst -o server
```